# Pre-merge checklist for a Claude tool written in C#

Run through these items before merging a tool for the beta tool runner in the Claude C# SDK, the helper that executes tools when Claude calls them. They follow the pattern of Anthropic's C# example, applied here to a distance converter.

```csharp
var milesToKmTool = new BetaRunnableTool
{
    Name = "miles_to_km",
    Definition = new BetaTool
    {
        Name = "miles_to_km",
        Description = "Convert miles to kilometers.",
        InputSchema = new InputSchema
        {
            Properties = new Dictionary<string, JsonElement>
            {
                ["miles"] = JsonSerializer.SerializeToElement(
                    new { type = "number", description = "Distance in miles" }
                ),
            },
            Required = ["miles"],
        },
    },
    Run = (toolUse, _) =>
    {
        var miles = toolUse.Input["miles"].GetDouble();
        return Task.FromResult<BetaToolResultBlockParamContent>($"{miles * 1.609344}");
    },
};

var runner = client.Beta.Messages.ToolRunner(
    new MessageCreateParams
    {
        Model = Model.ClaudeOpus5_6,
        MaxTokens = 1024,
        Messages = [new BetaUserMessageParam { Content = "How many km is 26 miles?" }],
    },
    [milesToKmTool]
);

await foreach (var message in runner)
{
    Console.WriteLine(message);
}
```

- [ ] **Both names match.** `Name` appears on the `BetaRunnableTool` and again on the `BetaTool` in `Definition`, with one value.
- [ ] **Every parameter is a `JsonElement`.** Entries in the `Properties` dictionary are built with `JsonSerializer.SerializeToElement`.
- [ ] **Mandatory parameters are named.** They are listed in `Required`.
- [ ] **`Run` reads arguments by key.** This pattern supplies no typed input object. The delegate indexes `toolUse.Input` and calls `.GetDouble()` for a number or `.GetString()` for text.
- [ ] **The result is a string.** It is returned through `Task.FromResult<BetaToolResultBlockParamContent>(...)`, and a number is converted to text first.
- [ ] **Tools come second.** `ToolRunner` takes `MessageCreateParams` and then the tool list. Go's `NewToolRunner(tools, params)` uses the opposite order, which matters when translating code.
- [ ] **The loop is asynchronous.** C# consumes messages with `await foreach (var message in runner)`. The Go equivalent ranges over `runner.All(ctx)` and checks `err` for each message.